# Whose account does a connector-backed artifact use?

An artifact is a live web page that Claude Code publishes from a session to claude.ai. It can call MCP connectors each time someone views it, so it shows current data instead of a snapshot. These connector calls are available on Pro, Max, Ultra, Team, and Enterprise plans and require Claude Code v2.1.209 or later.

**Identity.** By default, a connector call runs as the person looking at the page, not as the person who published it. Suppose Maya publishes a dashboard of open pull requests that reads from a GitHub connector. When her teammate Jon opens it, the list comes through Jon's connected tools. If their accounts can access different things, the two of them see different data on the same dashboard.

**Credentials.** The page itself never sees anyone's credentials. claude.ai makes each connector call on the page's behalf.

**Consent.** Before the page's first connector call, claude.ai asks the viewer for permission. Declining doesn't lock the viewer out: the page still appears, minus its live sections. The same is true for a viewer who hasn't connected a connector that the page uses.

**Actions.** A page isn't limited to reading. It can offer controls that invoke connector tools with side effects, such as posting a message or updating an issue. Such an action goes through the account of whoever selects the control, so Jon's click on an update button uses Jon's account.

**The exception.** Live sharing changes the default. If you turn on live sharing for a dashboard, the calls you share run through your own account. Check what data the dashboard shows before you share it.